**Ways to build an app with a Claude-powered platform**

Launching web and mobile apps with no code, using AI together with visual development, is the approach of Bubble, one of several app builders in claude.com's Powered by Claude directory. Chatting with an AI to produce apps and websites is how Bolt.new works. Organizations that need secure, AI-powered web applications built rapidly are the audience for Base44. Going from plain English to a production-ready app, with mobile, web, design, AI, backend, databases, auth, hosting and payments handled, is the stated offer of the conversational coding platform Anything.